A security reviewer examines an agent that runs several shell commands at once, each permitted to reach different extra hosts. He asks whether one command is walled off from the permissions of another.

In Anthropic Sandbox Runtime (srt), per-command network allow lists are attribution, not a boundary between concurrent commands of one session. A sandboxed process that presents another live invocation's id gets that invocation's allows. The srt README therefore advises registering a list just before spawning the wrapped command and unregistering it when the child exits or never started, because a registration that outlives its command widens the window in which its id is worth presenting.

```typescript
SandboxManager.registerCommandNetworkLists(commandId, {
  allowedDomains: ['registry.example.org', '*.cdn.example.org:443'],
})
const child = spawn(wrapped, { shell: true })
const unregister = () => SandboxManager.unregisterCommandNetworkLists(commandId)
child.once('exit', unregister)
child.once('error', unregister) // the child never started
```